Priya, a platform engineer at a logistics firm, stood up a trial of the Claude apps gateway on AWS and now wants to remove it, but her teardown keeps refusing to delete the database.

The refusal is intended. The Terraform module in `examples/gateway/aws/terraform` of the anthropics/claude-code repository, which runs the gateway on ECS Fargate, has guard rails tuned so that accidental deletion is hard while greenfield teardown stays easy. Its `deletion_protection` variable defaults to `true` and protects both the RDS database and the Application Load Balancer (ALB).

To remove the trial, she changes the value in `terraform.tfvars`:

```hcl
deletion_protection = false
```

She then applies before destroying, so that the change is recorded on RDS and the ALB. Without that apply, the destroy would still refuse.

```bash
terraform apply
terraform destroy
```